**We're about to have our self-hosted Agent Proxy pull credentials from a secret manager. What else does it need to reach?**

Whenever Claude Code's self-hosted Agent Proxy (beta) uses its cloud identity, a secret manager, OAuth 2.0 client credentials, or JWT bearer credentials, allow outbound access to the services that it calls for them. These include:

* AWS STS and Secrets Manager
* Google Cloud's token hosts
* `secretmanager.googleapis.com`
* the token URL of each OAuth credential

If a secret reference supplies a Google Cloud service account key, allow `oauth2.googleapis.com`. Token requests with such a key, and OAuth 2.0 token requests, connect directly and ignore `HTTPS_PROXY` and `NO_PROXY`.